**Q: Scopes for attaching dispositions and disposition sets to a Zoom Contact Center queue? Anything strange to watch for?**

One entry is written unusually. In the granular OAuth scopes reference of the Zoom plugin for Claude (`anthropics/knowledge-work-plugins`), the scope for assigning queue dispositions has a space where the matching delete scope has an underscore:

```
contact_center:read:list_dispositions:admin       # list
contact_center:write:queue disposition:admin      # assign
contact_center:delete:queue_disposition:admin     # unassign
```

The scopes for queue disposition sets contain no spaces:

```
contact_center:read:list_disposition_sets:admin     # list
contact_center:write:queue_disposition_set:admin    # assign
contact_center:delete:queue_disposition_set:admin   # unassign
```

Neither listing scope has `queue` in its resource name, while all four assign and unassign scopes do.